**What order do tunnels come back in from `GET /v1/organizations/tunnels`? Oldest first?**

The opposite: this Anthropic Admin API endpoint orders MCP tunnels by creation time, newest first. The most recently created tunnel that matches your request appears at the start of the `data` array on the first page. The results span the caller's whole organization unless you narrow them to one Workspace with the `workspace_id` query parameter, and archived tunnels are left out unless `include_archived` is set. Note that `GET /v1/organizations/tunnels` is deprecated. It is superseded by `/v1/tunnels` on the Claude API and will be removed after a migration window.